Marta, a platform engineer at a logistics firm, wants to send a bug fix to the Anthropic Terraform provider, but she worries that she will then have to answer users' questions about it for years. She has little spare time.

The Individual Contributor License Agreement v2.2, the file `CLA.md` in the `anthropics/terraform-provider-anthropic` repository, addresses this in section 6, "Support and Warranties." It reads: "You are not expected to provide support for Your Contributions, except to the extent You desire to provide support." A Contribution is original work that a contributor intentionally submits to Anthropic, PBC for inclusion in, or documentation of, its products.

The agreement leaves Marta three choices: she may provide support for free, for a fee, or not at all. She can submit the fix and decide for herself how much help, if any, to give afterward.